**Q: Does the reg-gap-analysis skill in Anthropic's claude-for-legal AI Governance plugin work from a built-in cheat sheet for each AI law? I'd have guessed it does.**

It does not. The skill tells Claude not to rely on hardcoded reference tables for specific regimes and to research the currently operative text of each regulation in scope. That research covers which obligations apply to the company's role (provider/builder, deployer, importer or distributor), which tier the system falls into under the regime's own classification (prohibited, high-risk, limited-risk, minimal, or the regime's equivalent), the live versus phase-in dates for each obligation, and any delegated acts, implementing acts or regulator guidance that affect interpretation. Claude cites primary sources with pinpoint references and flags ambiguity for attorney judgment.